**Q: It's my MCP proposal and it's ready for review, so I can flip it from Draft to In-Review myself, right?**

A: You shouldn't. Under SEP-1850, the Model Context Protocol process proposal created 2025-11-20, only sponsors should change the status field or the pull request labels of a SEP (an MCP proposal). As the author, you ask your sponsor, the Core Maintainer or Maintainer championing the proposal, to make the change.

Starting formal review is one of the sponsor's listed duties: they move the SEP from `Draft` to `In-Review` when it's ready, apply the matching label, and announce the change in a PR comment. This describes the process as accepted; SEP-1850 has Final status and is a historical record that omits later changes.